# Worked example: the Linked billing code exchange in Python

In Linked billing (Claude Platform OAuth, beta), your back end trades an authorization code for a connection to a customer's Claude organization. No SDK covers `auth.claude.com`, so this Python handler uses `httpx2`, which comes with the Anthropic SDK.

```python
import os
import secrets
from pathlib import Path

import httpx2


def handle_callback(params: dict[str, str], state: str, code_verifier: str) -> dict:
    if not secrets.compare_digest(params.get("state", "").encode(), state.encode()):
        raise ValueError("state does not match")
    if params.get("iss") != "https://identity.anthropic.com/users":
        raise ValueError("iss does not match")
    if "error" in params:
        raise PermissionError(params["error"])

    assertion_file = Path(os.environ["CLIENT_ASSERTION_FILE"])

    response = httpx2.post(
        "https://auth.claude.com/v1/oauth/token",
        json={
            "grant_type": "authorization_code",
            "code": params["code"],
            "code_verifier": code_verifier,
            "redirect_uri": "https://app.example.com/claude/billing/callback",
            "client_id": "clid_01ABcDeFgHiJkLmNoPqRsTuV",
            "client_assertion_type": "urn:ietf:params:oauth:client-assertion-type:jwt-bearer",
            "client_assertion": assertion_file.read_text().strip(),
        },
        timeout=10,
    )
    if not response.is_success:
        raise RuntimeError(f"Exchange failed: {response.status_code} {response.text}")
    return response.json()
```

The `params` argument holds the parameters that arrived at the redirect URI after approval. The first two checks reject a callback whose `state` or `iss` is missing or wrong: `secrets.compare_digest` confirms that the browser is the one that began the flow, and the `iss` comparison confirms that Claude sent it. The third check covers a callback with `error` instead of a code, where no connection exists.

The POST to `/v1/oauth/token` carries seven JSON fields, with `grant_type` set to `"authorization_code"`. A successful response contains `connection_id`, `access_token` and, when the approval asked for `offline_access`, a `refresh_token` for getting new access tokens. Save `connection_id` on the customer's record so that your back end can end the connection later. Nothing in the response identifies the organization that the customer selected.